Picture a coding assistant whose screen stays blank while Claude Fable 5.2 runs one tool after another. Two things can combine to cause that. The application may render `text` blocks alone, and the model's notes between tool calls do not arrive in that form. Those notes may also be blank on arrival, because the default display setting strips their text. The notes are progress-update `thinking` blocks, and the setting responsible is `thinking.display`, which is `"omitted"` unless the request changes it.